Zero data retention (ZDR) is a data handling status for which Claude's computer use tool is eligible, with restrictions that apply to Covered Models. Eligibility follows from how the tool works: it is client-side, so screenshots and files are captured and stored in the developer's environment and not by Anthropic. Anthropic processes the screenshot images and action requests in real time as part of each API call, and retention of those requests is governed by Claude Platform's API and data retention terms.